**Dead CI job: is the summary enough, per oncall-kit's runner example?**

No. The fourth first check in the fictional runner-infra triage reference from Anthropic's oncall-kit is headed "Read one dead job honestly," and it asks for the full log, not the summary. Its reason is that out-of-memory (OOM) and disk-full failures masquerade equally well as test failures and as "runner flakiness." A job that looks like a failed test, or that gets written off as a flaky runner, may have died from exhausted memory or disk. The check calls for reading one dead job in full.